**Worked example: checking an expense-report proposal**

A team wants AI to flag expense reports, and counsel wants to know what that means for the AI policy. The policy-monitor skill of the AI Governance plugin (`ai-governance-legal`) answers this in direct query mode, which runs when a description is passed as the argument:

```
/ai-governance-legal:policy-monitor "We want to use AI to automatically flag expense reports for review"
```

**Registry lookup.** Claude is directed to find the use case category in the use case registry, which records AI use cases and their status. The lookup shows the category as approved, conditional, never, or not present.

**Remaining checks.** Category is one of six points. The others are scope of AI use, automated decisions, disclosure to affected parties, vendor data use and human oversight. The table's verdict column marks 🟢 Covered, 🟡 Gap or 🔴 Conflict.

**Registry row.** Suppose expense flagging is not present. The output then drafts a row to add to the Use case registry in `~/.claude/plugins/config/claude-for-legal/ai-governance-legal/CLAUDE.md`, in this shape:

```
| [use case] | [Approved/Conditional] | [conditions] | — |
```

**Timing.** Severity decides the advice. A REQUIRED gap means the policy update should happen before expense flagging goes live, or immediately if it is already running. An ADVISABLE gap means the team can proceed and update the policy at the next policy refresh.

**Next steps.** The run closes with a decision tree. Its five default branches are draft the X, escalate, get more facts, watch and wait, and something else, and they are a starting point that Claude customizes to what the check produced. The lawyer picks the branch.